**Inside my approval function, how do I find out which desktop action Claude wants and with what arguments? TypeScript, and my prompt is async.**

Read them from the context argument. For the beta computer toolset, `confirm` is called with a `BetaComputerConfirmContext`: `ctx.member` holds the tool's name and `ctx.input` holds its input. Return a boolean; async is fine in TypeScript. Pass the function to your driver's constructor (`MyDesktop` here, with `askUser` as your own prompt):

```typescript
import type { BetaComputerConfirmContext } from "@anthropic-ai/sdk/helpers/beta/toolsets";

async function confirm(ctx: BetaComputerConfirmContext): Promise<boolean> {
  return askUser(`Allow "${ctx.member}"?\n${JSON.stringify(ctx.input)}`);
}

const desktop = new MyDesktop(display, { confirm });
```

In Python, import the type from `anthropic.tools.computer`, use `context.member` and `context.input`, and construct with `MyDesktop(display, confirm=confirm)`.